**Can someone give me the checklist for going from the Google managed Claude offering to the Anthropic managed one?**

Migrating from Claude Models on Google Cloud (Google managed) to Claude Models on Google Cloud (Anthropic managed) takes six steps:

1. Complete every account setup step for the Anthropic managed offering.
2. Grant the IAM role `roles/claude.user` to each identity that calls it, and set your project and workspace ID as environment variables.
3. Install the SDK package that provides the new client.
4. Replace the import and the client, for example `AnthropicVertex` with `AnthropicGoogleCloud` in Python.
5. Check the model IDs and features your code uses.
6. Run a test request to confirm the setup, then run your own code.